**Courses for using Claude through a cloud provider**

Teams that work with Claude on a cloud provider can pick a Claude Academy course that matches their environment. For Google Cloud there are 66 lessons and 9 quizzes in the course named "Claude on Google Cloud". Those using Amazon Bedrock get 65 lessons and 8 quizzes, one fewer of each, in the course titled "Claude with Amazon Bedrock".